Ten minutes after Keiko, an admin at a travel agency, stopped Claude from looking up emailed login codes, an agent told her it had just offered him one. She wonders whether the change saved, and whether staff are now locked out of sites that send codes.

The control is **One-time sign-in codes**, which Team and Enterprise admins turn on or off in **Organization settings > Capabilities**. A change may need up to an hour to reach a Claude desktop app that is already running, which can account for what the agent saw. The setting covers everyone in the organization, and it governs passcodes as well as sign-in codes. Nobody is locked out: with the setting off, users can type a sign-in code in themselves, but Claude can't find a passcode for them to approve.